The certificates' Secret of a Claude Enterprise MCP tunnel stack is named after the install. With Argo CD, the setup component stores the certificates in a Secret whose name matches the Application. With Helm, a new install that has its own name uses that name for the release and the namespace, and the Secret follows. A Helm install called `mcp-tunnel-3`, for instance, has a release, a namespace, and a certificates' Secret that all read `mcp-tunnel-3`.